# Worked example: a week of drafting with Claude for Legal

An in-house lawyer has installed four plugins from Anthropic's Claude for Legal repository: `commercial-legal`, `corporate-legal`, `employment-legal` and `privacy-legal`. She reviews every output, since each is a draft and not legal advice.

On Monday a colleague asks what a much-amended supplier contract now says. She runs `/commercial-legal:amendment-history`, and the Amendment Tracer shows how the contract changed across its base agreement and every amendment. One issue needs approval, so `/commercial-legal:escalation-flagger` has the Escalation Router route it to the right approver and draft the ask.

Tuesday is deal work. The Board Consent Drafter (`/corporate-legal:written-consent`) produces a unanimous written consent in house format, with precedent search. The Material Contracts Schedule Builder (`/corporate-legal:material-contract-schedule`) turns diligence findings into the disclosure schedule, using the purchase-agreement threshold.

Wednesday brings employment tasks. Policy Drafter (`/employment-legal:policy-drafting`) writes an employment policy, with state supplements wherever the law differs. She starts an internal investigation matter with `/employment-legal:investigation-open`, the command for Investigation Lead, an agent that also tracks, adds to and summarizes such matters.

On Thursday she runs `/privacy-legal:use-case-triage` on a proposed processing activity. Privacy Triager decides whether it can proceed, needs a Privacy Impact Assessment (PIA), or needs a mandatory GDPR DPIA, meaning a data protection impact assessment. Should the answer be a PIA, PIA Generator (`/privacy-legal:pia-generation`) creates one in house format.